**Our client exits happily when the event stream finishes cleanly, treating that as job complete. A teammate says that's a bug with async tools. Is she right?**

She is. In a Claude Managed Agents session with async tools (beta), a clean end of the stream doesn't show that the work is finished. The server can end a stream with no error after several minutes with no event, and a stream can also simply drop.

Your client should be ready to reconnect to the session. Record each call's ID before you start the call, and record its result before you send it. Keep both in storage that outlives the client, so that the records are still there if the process itself goes away.